**Restarting an unresponsive Claude Code background session**

To restart a background session that no longer responds in Claude Code, press Enter again. The prompt that asks for this keypress is:

```text
Press enter again to restart this session — it isn't responding
```

The same unresponsive state can also be reported more briefly, as `Session isn't responding`. Either message means that Claude Code is getting no response from the background session.